`CLAUDE_CODE_USE_ANTHROPIC_AWS=1` belongs to a block of four environment variables that routes Claude Code to Claude Platform on AWS through an LLM gateway, the proxy an organization runs between Claude Code and the model provider. The block takes the place of `ANTHROPIC_BASE_URL`, and it applies only when the gateway team has specifically named Claude Platform on AWS. In Bash or Zsh, with your own gateway URL and workspace ID substituted for the example values:

```bash
export ANTHROPIC_AWS_BASE_URL=https://llm-gateway.example.com/anthropic-aws
export ANTHROPIC_AWS_WORKSPACE_ID=wrkspc_01ABCDEFGHIJKLMN
export CLAUDE_CODE_SKIP_ANTHROPIC_AWS_AUTH=1
export CLAUDE_CODE_USE_ANTHROPIC_AWS=1
```